A script at a comic-lettering studio updates settings across several Claude workspaces using a Console Admin API key. The developer adds one field, `inference_data_privacy`, and the update stops working, even though an admin long ago let API keys handle sensitive Admin API requests.

That field sets a workspace's External Storage or human review, on either of these requests:

```
POST /v1/organizations/workspaces
POST /v1/organizations/workspaces/{workspace_id}
```

A Console Admin API key can't send `inference_data_privacy` even when **Allow API keys to perform sensitive actions** is on in the Claude Console, because the key doesn't belong to a user or service account. The script should send an access token with the `org:admin` scope and unset `ANTHROPIC_API_KEY`, since the SDK and the `ant` CLI send the key when both are set. If a tool takes only an API key, a personal key or service account key scoped to the organization is the alternative.